**`sandbox.bwrapPath` and `sandbox.socatPath`**

`sandbox.bwrapPath` and `sandbox.socatPath` are two managed settings in Claude Code that specify custom locations for binaries. The first points to the bubblewrap binary and the second points to the socat binary. Both apply on Linux and on WSL (Windows Subsystem for Linux). They arrived together in Claude Code 2.1.133, released on May 7, 2026.